A product manager at a trivia-night app keeps a spreadsheet of each external feature the product relies on, with columns for release stage and applicable terms. The developer who automated the handling of cases from Anthropic has to fill in a row.

For release stage, the entry is beta. Enterprise Frontier Safeguards is in beta, and so is the Safety Cases API, the part of the Compliance API that lists, reads, and responds to Safety Cases. That API is in beta on the Claude API, Claude Platform on AWS, and Claude Models on Google Cloud (Anthropic managed).

For terms, Enterprise Frontier Safeguards is available under the customer's agreement with Anthropic. Examples of such terms are:

- the Internal use only terms
- the Commercial Terms of Service (https://www.anthropic.com/legal/commercial-terms)
- the Service Specific Terms (https://www.anthropic.com/legal/service-specific-terms)

The developer records the ones that make up the company's own agreement.